Partway through a setup conversation, a transfer student named Wei realizes that he called one subject a strength early on and then described it as the one he dodges. He worries the muddle will be saved as is.

The law-student plugin's cold-start-interview skill, in Anthropic's claude-for-legal repository, has a check on each side of the save. Before writing the practice profile, it tells Claude to re-read the captured answers and catch contradictions, drifted specifics and gaps worth naming now. Wei's two descriptions of the same subject are the kind of contradiction this step looks for. After writing the profile to `~/.claude/plugins/config/claude-for-legal/law-student/CLAUDE.md`, Claude is told to confirm with the user: "Here's what I captured — anything wrong?" That question is Wei's chance to correct the record, which matters because every command in the plugin reads from this configuration.